**Identifying the skill, subagent, MCP tool, or command in a decision**

A skill in a Claude Code permission decision is identified by `skill_name`, an Agent or legacy Task call by `subagent_type`, and an MCP call by `mcp_server_name` and `mcp_tool_name`. Bash tool calls carry `bash_command`, `full_command`, `timeout`, `description`, and `dangerouslyDisableSandbox`. Only the first three of those come from the desktop app's workspace bash tool, although its `tool_name` is also `Bash`. All of these fields sit inside the `tool_parameters` JSON string on the `claude_code.tool_decision` OpenTelemetry event when `OTEL_LOG_TOOL_DETAILS=1` is set.